An engineer at a furniture retailer is building an internal dashboard that answers one question: which code can Claude reach from Slack? Her plan is to read each team's granted repositories nightly and label the result "complete GitHub access."

The Claude Tag API, a beta for Claude Enterprise organizations only, supplies part of the answer. A Claude Tag Bundle gives Claude GitHub access wherever it is attached in Slack, and one request returns its two lists. In Python:

```python
client = anthropic.Anthropic()

result = client.beta.organization.claude_tag.bundles.repositories.retrieve(
    "capp_011CZkZjLP1cWxj5EtMmdgbq"
)
```

The response carries `repositories` for write access and `read_only_repositories` for read-only access. These lists aren't a full audit, because a Bundle can hold access that they leave out, such as to a personal account's repositories. Her dashboard should label the data as listed repositories and avoid calling it complete.